A document-drafting loop on the Claude API issues each request immediately after the previous one ends, yet a 7-minute response still outlasts its cached prefix. The entry's 5 minutes were used up during generation; even a 4-minute response would have left only about 1 minute. Reads spaced 5 to 60 minutes apart by slow generations call for the 1-hour TTL (time-to-live):

```json
"cache_control": {"type": "ephemeral", "ttl": "1h"}
```

Claude Fable 5.2 and 5.1 and Claude Mythos 5.2 and 5.1 are the exception, since a `max_tokens: 0` keep-alive refresh generally costs less there.